Organization-level Terraform work on the Claude API stays out of reach for a federated job whose service account still has the default `developer` role, even under a rule with admin scope. The account's `organization_role` must be `admin`, and the rule targeting it must grant `org:admin`. Such a rule is set up in the Claude Console. With both in place, the Anthropic Terraform provider can manage organization resources via a Workload Identity Federation profile, within federation's permissions and constraints.